Two opposite symptoms point to the same part of an Agent Skill. A skill that stays idle when a user brings a relevant task may have been described too vaguely, and a skill that activates on unrelated requests may have been described too broadly. Agents rely mainly on one piece of text when choosing whether to load a skill for the task in front of them. That text is the `description` field, which the author writes in the frontmatter of the skill's `SKILL.md` file.